Opting in to `drop_block` tells the Claude API to discard a replayed `thinking` block that fails the preserved-thinking check, where the default would be a 400 error. The option is never applied unless the developer chooses it. It also repairs nothing: the edit to an earlier turn, the `system` prompt or the `tools` stays in the harness, which is the code that builds requests. On a preserved-thinking model such as Claude Fable 5.1, the reasoning vanishes silently, and Claude re-creates it, which can increase output tokens.